# How to lay out a Claude prompt for caching with one explicit breakpoint

Prompt caching in the Claude Messages API reuses a prompt prefix across requests. An explicit breakpoint is a `cache_control` parameter placed directly on a content block. These steps set one up.

1. **Put static content first.** Tool definitions, system instructions, context and examples belong at the beginning of the prompt.
2. **Account for the prefix order.** Cache prefixes are built from `tools`, then `system`, then `messages`. Each level builds on those before it, so a prefix ending in `system` includes any `tools`.
3. **Find the last shared block.** Compare the requests that should share a cache and pick the last block whose prefix is identical in all of them. If the prompt ends with a timestamp, per-request context or the incoming message, that block is the end of the static part.
4. **Mark that block.** Add `cache_control` to it and leave the varying suffix unmarked.

This Python SDK function caches the instructions and reference text while the question varies:

```python
client = anthropic.Anthropic()

def ask(instructions, reference_text, question):
    return client.messages.create(
        model="claude-opus-5-6",
        max_tokens=1024,
        system=[
            {"type": "text", "text": instructions},
            {
                "type": "text",
                "text": reference_text,
                "cache_control": {"type": "ephemeral"},
            },
        ],
        messages=[{"role": "user", "content": question}],
    )
```

A single breakpoint can do the job here, because automatic prefix checking locates the longest prefix that a prior request wrote to the cache. The first call writes an entry ending at `reference_text`, and later calls with the same system blocks read it while the entry lasts, which is 5 minutes by default. On the Claude API, Claude Opus 5.6 has a minimum cacheable prompt length of 512 tokens.